For OKX account data in Claude, eleven read-only tools are listed. Two are named for balances (`account_get_balance`, `account_get_asset_balance`), two for bills (`account_get_bills`, `account_get_bills_archive`) and two for positions (`account_get_positions`, `account_get_positions_history`). Three carry "max" in their names (`account_get_max_size`, `account_get_max_avail_size`, `account_get_max_withdrawal`), and the remaining two are `account_get_config` and `account_get_trade_fee`. All belong to the Claude marketplace plugin OKX-Global-ATK-Simple.